**Removing beta headers for Claude Opus 5.6**

Beta header removal is a migration step for Messages API requests that move to Claude Opus 5.6 from Claude Opus 4.7, Claude Opus 4.6, Claude Opus 4.5 or Claude Opus 4.1. Drop each beta header that Claude Opus 5.6 doesn't need. The checklist leaves this item out for Claude Opus 4.8, Claude Opus 5, Claude Opus 5.5 and the Sonnet starting models.